**Q: I am the administrator, and I still don't see Resume on a paused agent's page in the self-hosted Claude Managed Agents console. Is it a bug?**

Check first whether risk detection is off on the server, because that can leave the page with no **Resume**. Work through the reasons that risk detection doesn't appear in the console:

- You use your own authorization service.
- The server is set up for several tenants or to reject calls with no workspace.
- The release doesn't include risk detection.
- `risk_detection.serve` is `false`.
- The database migration hasn't been applied, or the servers' database role lacks privileges on the new tables.
- A proxy doesn't pass `/cma-server/console/features` with the caller's `Authorization` header.